**Q: A coworker told me that anything sent as a Claude batch takes a full day to come back. Is that right? I'd like to use it, but a day every time feels slow.**

Your coworker is quoting the ceiling as if it were the norm. With the Claude Message Batches API, which processes Messages API requests asynchronously, most batches complete within 1 hour. The 24-hour figure is the maximum processing time. In practice you can expect the typical batch back inside the first hour, while designing your pipeline so that it still works when a batch takes as long as 24 hours. You don't need to guess when a batch is done: retrieve it and check whether its `processing_status` has become `"ended"`.